**Q: New to this. I've got a chunk of a help article, its heading and its link. What goes where when I send it to Claude as a search result from Go?**

A search result is a block of text you retrieved yourself and pass to the Claude API. The Anthropic Go SDK models it as `anthropic.SearchResultBlockParam`, where you fill in four fields. `Source` is a string, such as your article's URL. `Title` is also a string and suits the heading. `Content` holds the chunk as a slice of text blocks, and `Citations` controls whether citations are enabled.

```go
&anthropic.SearchResultBlockParam{
    Source:    "https://docs.example.com/auth",
    Title:     "Authentication",
    Content:   []anthropic.TextBlockParam{{Text: "Send the API key in the Authorization header."}},
    Citations: anthropic.CitationsConfigParam{Enabled: anthropic.Bool(true)},
}
```

Assign that pointer to the `OfSearchResult` field of `anthropic.ContentBlockParamUnion` to use it as message content.